# Textbook passage: the two layers of checking an external key

When an organization webhook (beta, Claude API) reports on a customer-managed encryption key (CMEK), called an external key in the Admin API, the check that follows has a key-level layer and a workspace-level layer.

## Layer one: the key

For `external_key.failed` and `external_key.recovered` alike, the receiver returns `2xx` and then validates the key. The ID comes from `data.id`, and the credential is an Admin API key or an `org:admin` token:

```
POST /v1/organizations/external_keys/ekey_011CZkZFr7KpXc4nMgSvQh3w/validate
```

A `status` of `failure` has two branches. If the `error` message says to try again, follow it and validate once more. Any other message calls for CMEK troubleshooting.

## Layer two: the workspaces

A `status` of `success` leaves a question open, since validation tests one workspace at most. The key management service (KMS) might still refuse the others, as can happen with an AWS key policy that lists workspaces. To cover them all, list workspaces with `include_default=true`, keep those whose `external_key_id` equals the key's ID, and send a Messages API request in each one, using an API key that can act in that workspace.

Each request ends in one of three ways. `cmek_key_disabled` or `cmek_key_network_blocked` shows that the KMS refuses Anthropic. `cmek_key_unreachable` shows that Anthropic can't reach the KMS. Success is ambiguous: either the key works, or it stopped working less than an hour ago. Requests can go on succeeding for up to 1 hour after a key stops working, so a request that succeeds is sent again an hour after `external_key.failed`.